**"Your GitHub organization requires single sign-on" in Claude Code**

When single sign-on blocks Claude's repository access as Claude Code starts a cloud session, for example with `/autofix-pr`, it shows:

```text
Your GitHub organization requires single sign-on. Disconnect and reconnect GitHub on the Connectors page in Claude on the web, click Authorize next to your organization when GitHub asks, then try again.
```

One step comes before those instructions: sign in to your organization with single sign-on on GitHub. Then follow the message's steps on the Connectors page at https://claude.ai/customize/connectors and rerun the command.